**Q: Which presentation functions does the entertainment vertical add in anthropics/commerce-agents?**

The ACME Tickets example adds three, each in its own file under `examples/entertainment/api/`:

- `present_venue_map`, in `venue_map.py`, shows the room's tiers together with live prices and counts.
- `present_hold`, in `hold_view.py`, shows the lines that are being held and the countdown on the hold.
- `present_event_pacing`, in `event_pacing.py`, shows sell-through for each tier measured against the comparable baseline, along with the hold buckets and the depth of the waitlist.

The first two match storefront features, the room map and timed holds, while the third matches the pacing that the merchant portal shows for each event.